**`tags: ["v*"]` in the MCP Registry publishing workflow**

The `tags: ["v*"]` filter under `on: push` is the trigger in the example GitHub Actions workflows that publish a Model Context Protocol server to the MCP Registry (currently in preview). It starts the workflow when a version tag such as v1.0.0 is pushed. The `publish` job then runs on `ubuntu-latest`.

```yaml
on:
  push:
    tags: ["v*"] # Triggers on version tags like v1.0.0

jobs:
  publish:
    runs-on: ubuntu-latest
```